Who owns most of the company, and where and when was it registered? Your legal team answers that with the majority owner, any record of ownership, the registration country, number and date, plus the legal name and addresses. Finance adds a sourced, publicly available figure; revenue, valuation, funding raised or employee count qualifies, and one is the minimum. The product team links and briefly describes any Claude-based product, noting whether outsiders use it and can prompt the model. A company submits all of this when applying to Anthropic for Enterprise Frontier Safeguards (beta).